**Q: Claude proposed some pieces of work in my Cowork project. Will it begin them if I ignore the message? And are suggestions only for a first project?**

Claude starts none of its suggestions by itself. To act on one, select it, and a thread starts on that piece of work. Suggestions aren't limited to your first project either. Claude writes first in your first project's chat, but in any project you can ask Claude to suggest what to start. This works when your organization deploys Claude Desktop with its own model provider and has turned on the project coordinator.